A long-lived Node.js service that runs agent tools on your own machines for Claude Managed Agents (a self-hosted environment) needs five inputs: a client built with the environment key as `authToken`, the environment ID, the key itself, a working directory, and an abort signal for shutdown. The ID and key come from `ANTHROPIC_ENVIRONMENT_ID` and `ANTHROPIC_ENVIRONMENT_KEY`. All five go to the constructor of the beta TypeScript helper `EnvironmentWorker`, whose `run()` method loops until cancelled.

```typescript
import Anthropic from "@anthropic-ai/sdk";
import { EnvironmentWorker } from "@anthropic-ai/sdk/helpers/beta/environments";

const ctrl = new AbortController();
process.once("SIGINT", () => ctrl.abort());
process.once("SIGTERM", () => ctrl.abort());

const environmentId = process.env.ANTHROPIC_ENVIRONMENT_ID!;
const environmentKey = process.env.ANTHROPIC_ENVIRONMENT_KEY!;
const client = new Anthropic({ authToken: environmentKey });

const worker = new EnvironmentWorker({
  client,
  environmentId,
  environmentKey,
  workdir: "/workspace",
  signal: ctrl.signal
});
await worker.run();
```